The $500 USD cap on a Claude Team plan's pooled monthly API credit holds no matter how the seat count moves. Below that ceiling, timing rules apply. A seat added to the plan is counted starting with the next billing month's credit. A seat that is removed remains on the plan until renewal, and the credit might be lower from then on.